A developer at a furniture manufacturer asks Claude to sort assembly-manual passages by relevance and send back the best ones in full. The ordering is good, but warehouse staff sit waiting while long passages are written out again word for word.

The Claude Academy course on Claude with Google Cloud's Vertex AI names the key optimization for re-ranking, the step in which Claude reorders results after a hybrid vector and BM25 search: use document IDs. Asking Claude for the complete text of each relevant document wastes time while it copies large amounts of text. The developer should assign every text chunk a unique ID ahead of time, include each ID beside its chunk in the prompt, and ask Claude to return only those IDs in the preferred order. Re-ranking becomes much faster and still delivers the reordered results.